**Q: Do old Cowork cloud tasks break if we turn off Cowork in the cloud after moving to Chat and Cowork unified?**

They don't. Earlier Cowork tasks that ran in the cloud need neither Cowork nor Cowork in the cloud to stay on. They keep working with Chat and Cowork unified, the new unified Claude experience on Enterprise plans, as long as the member's role has Chat and Code execution and file creation. Scheduled cloud tasks also need Scheduled tasks on that role.

Tasks that ran on a member's own computer follow a different rule: they open read-only when Cowork is off for the role or the organization.